On a train to a client visit, Priya, a sales engineer, opens the Claude app on her phone and finds that her company's organization no longer shows a chat. She needs one quick answer before the meeting, and her laptop is buried in her luggage. An owner has turned on the Mobile app restriction setting, a Team and Enterprise control over whether work accounts can be used in Claude Mobile apps.

That setting reaches only the mobile apps. Claude on the web is unaffected, including when it runs in a phone's browser, so Priya can open her browser and sign in to Claude there. Claude Desktop on her laptop is also outside the setting's scope and works as it did before.